A vineyard's tour-booking chatbot has called Claude Opus 5 through the Claude API since launch. The winery's new hosting partner runs everything on Amazon Bedrock, and the developer plans to copy the settings file over unchanged.

One line has to change, because Bedrock names the model differently. The model ID is the string that selects the model in each request, and Claude Opus 5 has three of them:

```text
Amazon Bedrock                     anthropic.claude-opus-5
Amazon Bedrock (bedrock-runtime)   global.anthropic.claude-opus-5
Every other platform               claude-opus-5
```

The plain `claude-opus-5` covers the Claude API, Microsoft Foundry, Claude Platform on AWS, and Claude Models on Google Cloud in both its Google managed and Anthropic managed forms. Claude Platform on AWS is easy to confuse with Bedrock, but it takes the unprefixed ID. The chatbot needs the `global.` form only if it goes through bedrock-runtime.